In the staging config of a concert-ticketing FAQ bot, someone typed the app's display name into the setting that identifies the app. Now every attempt to look up or disconnect a promoter fails with `400`.

Those calls are the status check (`GET /v1/user_profiles/{id}`) and the unlink endpoint (`POST /v1/user_profiles/{id}/unlink`) of Linked billing, part of the Claude Platform OAuth Beta Service. Both reject an `oauth_app_id` that isn't in the form of a client ID with a `400`. The unlink endpoint gives the same status when the field is missing altogether. A well-formed unlink body carries the app's client ID:

```json
{"oauth_app_id": "clid_01ABcDeFgHiJkLmNoPqRsTuV"}
```

Replace the display name with your own app's client ID. If the status check keeps returning `400` afterward, look at the headers, since that call also returns `400` when the beta header is missing.